### What survives when a cloud session's VM is reclaimed

Conversation history carries over when Anthropic reclaims the VM of a Claude Code cloud session in an Anthropic-hosted environment, and so does tracking of any MCP tasks a connector is still running. Everything else in the background, whether in progress or pending, is gone, along with files stored nowhere but the old VM. To get a new VM with the restorable state, go to claude.ai/code and reopen the session.